The owner of a two-person grant-writing consultancy asks her developer for one thing: an email whenever their drafting tool stops for money reasons. He wires the alert to HTTP 402 and considers the job finished. Half of the cases are still uncovered.

The Claude API reports payment and spending problems under two different codes. A billing or payment problem returns 402 `billing_error`. Reaching a monthly spend cap returns 429 `rate_limit_error`, which is the same code and type used for sending too many requests. Neither money-related case is retryable. This makes the spend-cap 429 an exception, because an ordinary too-many-requests 429 can be retried. The alert therefore has to fire on a 402 and also on a 429 caused by the monthly spend cap, and the tool should resend the request in neither situation.